`output-300k-2026-03-24` is a beta header for the Message Batches API that permits up to 300k output tokens. The models that support it are Claude Opus 5.5, Claude Opus 5, Claude Opus 4.8, Claude Opus 4.7, Claude Opus 4.6, Claude Sonnet 5.5, Claude Sonnet 5, Claude Sonnet 4.6, and Claude Haiku 5.5. Claude Sonnet 5.6 does not appear in that list of supported models.